**How late can an expired JWT be before Claude's Workload Identity Federation rejects it? My long-running worker started failing with 401 after a while.**

The leeway is 30 seconds. Once the JWT's `exp` claim is further in the past than that clock-skew window, the token exchange at `POST /v1/oauth/token` fails with `401` `authentication_error`.

Check two things. First, confirm that your identity provider is projecting a fresh token. Second, confirm that the Anthropic SDK is rereading the token file. When you point `ANTHROPIC_IDENTITY_TOKEN_FILE` at the JWT's path, the SDK reads that file again on every exchange, which keeps tokens that rotate on disk current. `ANTHROPIC_IDENTITY_TOKEN`, by contrast, holds a literal JWT string.